**What gaps should go in our rollout plan for Claude Tag read-only mode?** *I've been burned by "lock" features with fine print.*

Plan for two. Claude Tag read-only mode makes claude.ai and Slack refuse most manual changes to Claude Tag, with these limits:

1. **Access can still expand.** The mode allows some changes to Claude Tag Bundles, which give Claude access to things such as repositories, so people can widen that access.
2. **Some refused changes have no endpoint.** When the Claude Tag API can't make a change either, as with disconnecting a Slack workspace, an organization owner must turn the mode off, and it refuses nothing until an owner re-enables it.

The API is in beta for Claude Enterprise organizations only.